Mariana, a bookkeeper, connected a folder called "Receipts" on her laptop to a Claude session that runs in the cloud. Over the weekend she tidied her files and renamed it "Receipts 2025". On Monday she asked Claude to total the new receipts, and Claude could no longer find the folder.

The files are still there. When a folder on your computer is connected to a session that runs in the cloud, Claude reaches it by its location. A rename changes that location, and so does a move, so Claude looks in the old place and doesn't find the folder.

On a Mac with macOS 14 or later, Claude Desktop can often spot the folder at its new location and ask whether to keep it connected. If no such question appears, Mariana connects the folder to the session again from its new location.